**Four Ways the Legal Plugin for Claude Handles Agreements: A Comparison**

The Legal plugin in the Claude marketplace has several tools that touch agreements, and each answers a different question.

| Tool | Works on | What it does |
|---|---|---|
| `/triage-nda` | Incoming NDAs (non-disclosure agreements) | Pre-screens rapidly and assigns a category |
| `/review-contract` | Contracts, such as vendor or customer agreements | Reviews clause by clause against the playbook |
| `/vendor-check` | Vendor agreements | Checks agreement status |
| `legal-risk-assessment` skill | Legal risks | Assesses and classifies them |

The first two differ in purpose and in output. `/triage-nda` sorts: an NDA comes out categorized for standard approval, counsel review or full review. `/review-contract` examines the text in detail against the organization's configured negotiation playbook and returns GREEN/YELLOW/RED flags with specific redline suggestions. Its `review-contract` skill flags deviations, generates redlines and adds business impact analysis.

For a vendor agreement, two commands can apply. A question about where the agreement stands goes to `/vendor-check`, while a question about how its clauses compare with the playbook goes to `/review-contract`.

The `legal-risk-assessment` skill looks at risk itself. It uses a severity-by-likelihood framework with escalation criteria, and it is meant for evaluating contract risk, assessing deal exposure or classifying issues by severity.

Whichever tool is used, the plugin's listing says that licensed attorneys should review all outputs.